Before reporting status to a steering group, a project manager asks whether the verdicts on the progress display come from real results or from an AI's summary of them. The Code Modernization plugin's early-access live progress pane in Claude Code does not call a model. It reads the phases and approval of the brief, the plan document that gets signed, by pattern from the file itself. It reads the verdicts from `VERIFICATION.json` exactly as the script wrote them there. Anything that cannot be read in those ways is shown as unknown and is not guessed. An unknown on the pane therefore tells the manager that the pane could not read the value from disk, and the file is the place to look.